A `.us`-issued idToken, used when the Claude Office add-in works with Bedrock or workload identity federation (WIF), has the issuer `https://login.microsoftonline.us/{tenant}/v2.0`. The AWS OIDC identity provider has to be configured with that issuer and not with the `.com` one. This note is part of the sovereign-cloud guidance for the `/claude-for-msft-365-install:manifest` command in Anthropic's anthropics/financial-services repository.